Interleaved thinking, the reasoning that Claude does between tool calls, has beta status for Claude Opus 4.5 and Claude Haiku 4.5 on Claude Models on Google Cloud (Google managed) and on Microsoft Foundry (hosted on Anthropic). The beta runs through the Messages API. Both models interleave only when the deprecated extended thinking is used along with the `interleaved-thinking-2025-05-14` beta header.